Reviewing a teammate's smoke test for a food-truck locator, an engineer notices that the JSON never says which model to use and nearly flags it as a bug.

The test is correct. In a curl request to the InvokeModel API on Amazon Bedrock's `bedrock-runtime` endpoint, the model ID is part of the URL path, between `/model/` and `/invoke`, and the body has no `model` field. For Claude's US regional endpoint, the ID `us.anthropic.claude-opus-5-6` goes into a `us-west-2` address:

```bash
curl https://bedrock-runtime.us-west-2.amazonaws.com/model/us.anthropic.claude-opus-5-6/invoke \
  --aws-sigv4 "aws:amz:us-west-2:bedrock" \
  -u "$AWS_ACCESS_KEY_ID:$AWS_SECRET_ACCESS_KEY" \
  -H "x-amz-security-token: $AWS_SESSION_TOKEN" \
  -H "content-type: application/json" \
  -d '{
    "anthropic_version": "bedrock-2023-05-31",
    "max_tokens": 1024,
    "messages": [{"role": "user", "content": "Describe a taco truck in one line."}]
  }'
```

Three fields make up the body: `anthropic_version`, `max_tokens` and `messages`. The `us.` prefix routes traffic through US regions, and `us-west-2` is a region that it covers.